An online learning company has a dozen services in one Kubernetes namespace that all call the Claude API. A second team, in its own `tutoring` namespace, now asks for access, and the platform engineer is tempted to broaden the existing pattern to cover both.

Workload Identity Federation handles this by scoping on a path segment of the SPIFFE ID, the workload's identity URI. In a federation rule's `match` block, this prefix covers every workload registered under the `inference` namespace:

```json
{
  "subject_prefix": "spiffe://prod.example.com/ns/inference/*",
  "audience": "https://api.anthropic.com"
}
```

The second team should get a separate federation rule and a separate Anthropic service account, and the first rule stays as it is. The new rule uses `spiffe://prod.example.com/ns/tutoring/*` and targets the new account through `service_account_id`. Its `fdrl_...` ID goes into those workloads' `ANTHROPIC_FEDERATION_RULE_ID` environment variable.